**Half-migrated pagination in a Managed Agents integration**

A file-list request should use one pagination style, never both. Sending `after_id` or `before_id` together with `page` or `ids[]` isn't permitted on `GET /v1/files`, even where the older cursors still work. They remain accepted as a compatibility measure when `files-api-2025-04-14` is absent and the request carries one particular Managed Agents beta. Later Managed Agents beta versions drop that support. The beta that keeps it is `managed-agents-2026-04-01`.